**Q: For my test suite: is an empty `anthropic-version` the same case as no `anthropic-version` on the Compliance API?**

Treat them as two cases, because Anthropic's Compliance API handles them differently.

| Request | Result |
| --- | --- |
| Header sent, value empty | 400 `invalid_request_error` from every endpoint |
| Header sent, value not an available version | 400 `invalid_request_error` from every endpoint |
| Header omitted | 400 `invalid_request_error` from some endpoints; the others process the request as version `2023-06-01` |

A bad value therefore fails uniformly, while a missing header can pass on one endpoint and fail on another. A test that hits a single endpoint may not catch the omission. Assert that your client always sends the header with an available version, such as `2026-10-21`.